**Worked example: a release-day tidy-up with the Claude Files and Skills APIs**

A developer ships a new report template, a revised custom skill with the ID `skill_abc123`, and wants to clear out leftovers from testing. The Files and Skills APIs are out of beta, so none of the requests below sends a beta header.

The files come first. She uploads the new template, lists what is stored, and spots an old draft:

```http
POST   /v1/files                      # UploadFile
GET    /v1/files                      # ListFiles
GET    /v1/files/{file_id}            # GetFile
GET    /v1/files/{file_id}/content    # DownloadFile
DELETE /v1/files/{file_id}            # DeleteFile
```

The third request, exposed in the SDK as `retrieve_metadata`, returns only metadata, which she uses to check that she has the right draft. The fourth fetches the content so that she has a local copy before the delete.

Next is the skill. It already exists, so she doesn't repeat `POST /v1/skills` (CreateSkill). The revision goes in as a new version of the same skill:

```http
POST   /v1/skills/skill_abc123/versions            # CreateVersion
GET    /v1/skills/skill_abc123/versions            # ListVersions
GET    /v1/skills/skill_abc123/versions/{version}  # GetVersion
DELETE /v1/skills/skill_abc123/versions/{version}  # DeleteVersion
```

The listing reveals a version left over from an experiment. She retrieves it to be certain, then deletes it at the same path by switching the method from `GET` to `DELETE`.

Finally, `GET /v1/skills` (ListSkills) turns up a throwaway skill from a prototype. She inspects it with `GET /v1/skills/{skill_id}` (GetSkill) and removes it with `DELETE /v1/skills/{skill_id}` (DeleteSkill). This shorter path targets the skill itself, whereas the earlier delete named a single version of `skill_abc123`.